**"Access restricted by network policy": which setting lifts it?**

Solo developer here, so there's no admin to ask. Code in my `limited` cloud sandbox (Claude Managed Agents, beta) calls the Claude API with a valid key and receives this 403:

```
Access restricted by network policy. Contact IT Administrator.
```

**Answer:** Despite the wording, this response comes from the Claude API. It is the message for restricted calls from a `limited` cloud sandbox that fail with 403 and have no more specific vault or memory message. Move the call out of the sandbox. Adding hostnames to `allowed_hosts` does not fix it, and you should not turn on `unrestricted` networking, which lets anything in the sandbox leave it. A 403 that names a blocked host is a separate error about the environment's allowed hosts.